**Exercises: tool or no tool in the Claude API**

A tool is an operation that your application (or Anthropic's servers) runs when Claude requests it. Tool use is right when a task demands something that text generation cannot supply: a side effect, fresh or external data, output of guaranteed shape, or access to an existing system. Decide each case before reading the answer.

**1. "What causes the seasons?"**
No tool. This is general knowledge that Claude can answer from training, asked once, with no side effect. Nothing exists for a tool to run.

**2. "Will it rain in Lisbon this afternoon?"**
Tool. Today's weather is not in training data, so something has to fetch it.

**3. "Save these meeting notes as a file in the project folder."**
Tool. Claude can describe writing a file, and it can draft the contents, but only a tool can perform the write. Sending an email and updating a record belong to the same class.

**4. "Put this paragraph into French."**
No tool. Translation, like summarization, needs no round trip.

**5. "How many units of part A-17 are in our warehouse?"**
Tool. The count lives in a database specific to your system.

**6. A developer proposes a tool that capitalizes a three-word heading.**
No tool. A call costs one additional round trip at minimum. When the response is trivial, that latency dominates, and the overhead can outweigh the job being done.